**Declaring `BetaWaitTool20261101`**

`BetaWaitTool20261101`, the wait tool that the model calls while a running tool call has no result yet, has two declaration rules in the Claude beta Messages API. The advice is to declare it from the first request of a conversation, so that `tools` does not change midway. The hard requirement begins later: a request must declare it once `messages` holds a `tool_result` whose `status` is `running`, or a later result for the same call.